**Should I build a fallback path for when the advisor is down?**

*We run overnight coding jobs with `claude-sonnet-5` doing the work and `claude-opus-5-6` advising. If the advisor breaks at 3 a.m., is the whole request lost?*

The request survives. With Claude's advisor tool (beta, Messages API), the executor is the model doing the task and the advisor is the model it consults mid-generation. When a consultation fails, the error is placed inside the `advisor_tool_result` block instead of failing the API request. The executor receives that error and carries on with the task without further advice. You still get a response, so the practical risk is output written without the advisor's plan. If that matters for a job, inspect the result blocks afterward and decide whether to rerun it.